The download endpoint of the Claude Enterprise Plugins API, `GET /v1/organizations/plugins/{plugin_id}/versions/{version}/content`, accepts only a version ID in `{version}`. The literal `latest` does not work there. Obtain the ID beforehand in one of two ways: read the plugin and take its `served_version_id` (the version members are served) or its `latest_version_id` (the newest version), or call `GET /v1/organizations/plugins/{plugin_id}/versions/latest`, which returns the newest version with its ID.